Running `ant apply` syncs agent and environment definitions for Claude Managed Agents (beta) from files kept under version control. It is the recommended way to define these resources, ahead of creating them through SDK calls such as `client.Beta.Agents.Create` and `client.Beta.Environments.Create` in C#. Those SDK calls remain available. A developer who must use them should make the calls during setup and store the resulting IDs, since agents are persistent and are meant to be created once.